**Q: I'm about to spend the afternoon on work for another team. Can I make just this Claude Code session show up under their claude.ai Project in our usage reports, without editing config files?**

Yes, use the `/project` command inside Claude Code. Give it the Project's address or its ID:

```text
/project https://claude.ai/project/4b1d7e2a-9c3f-4e8a-b6d1-2f5a7c9e0b13
```

The current session's usage is then reported under that Project. To see which Project the session is using, run `/project` with nothing after it.

The command needs Claude Code v2.1.345 or later, feature-flag fetching, and a session that meets the requirements for sending a Project, such as signing in with your claude.ai account. It is available on Enterprise plans, depending on your organization's data and compliance setup. The choice lasts until Claude Code restarts, unless another source takes precedence.